**Listing two values in `allowed_callers`**

`allowed_callers` on a Claude API tool accepts both caller values together, which lets Claude call the tool directly or from within code execution:

```json
"allowed_callers": ["direct", "code_execution_20260120"]
```

The combination is valid, but the recommendation is one caller per tool, either `["direct"]` or `["code_execution_20260120"]`. A single value gives clearer guidance on how best to use the tool. Calls from code, known as programmatic tool calling, require `code_execution_20260120` or later and a supported model such as `claude-opus-5-6`.